**Getting reduced safeguards on Claude Opus and Sonnet for security work**

Security teams doing legitimate cybersecurity work and wanting reduced safeguards on Claude Opus and Sonnet models were told by Anthropic, on August 21, 2026, to apply to the Cyber Verification Program. The advice covered the period before details of the program's planned expansion were shared. For teams already enrolled and accepted, the message was different: "no action is needed; we'll reach out with updates."